**How do I get my own data in front of an agent in Claude Managed Agents? I'm new to this and have a spreadsheet export I want it to analyze.**

Two steps are involved. First, upload the file through the Files API, which stores it and returns a file ID. Second, mount that file in the session's sandbox, the environment where the agent works, by listing the ID in the session's `resources` array. Once mounted, the file is available for the agent to read and process.

Uploading alone doesn't put the file in the sandbox; mounting is the step that does. Claude Managed Agents is in beta (header `managed-agents-2026-04-01`). Amazon Bedrock is the exception to this flow, because sessions there receive files without the Files API.